**Q: I tried to switch off human review through the Claude API's beta Organization API and got a 400 with `approval_required`. Whose approval is it asking for?**

Anthropic's. Turning human review off needs Anthropic's approval for the organization, and the `approval_required` error (HTTP status 400) means that your organization doesn't have that approval. To request it, contact Anthropic support.

The error's details object has the type `BetaApprovalRequiredErrorDetails`. Along with `error_code: "approval_required"`, it includes a string named `field`, which identifies the request field that needs the approval. Read `field` to learn which part of your request triggered the error.